**Am I right that Claude's Azure plugin goes further than advice and can do real work, like troubleshooting my infrastructure?**

Yes, according to its listing in the Claude plugin marketplace on claude.com. The listing says that the Azure plugin enables Claude "to perform real-world tasks" and names four of them: listing resources, validating deployments, diagnosing infrastructure issues and optimizing costs. Troubleshooting matches the third item, diagnosing infrastructure issues. The listing gives the scope of these tasks as "50+ Azure services." It also describes how the plugin is put together: it integrates the Azure MCP server and specialized Azure skills, with the stated aim of moving beyond generic advice.